**Comparison: Checkmarx Triage Assist and Remediation Assist**

Checkmarx, an application security platform, offers two agents that act on vulnerabilities after they have been found. Both rely on Claude for their reasoning, as does Checkmarx Fusion, the company's hybrid code security engine. The two agents do different jobs, compared here as Checkmarx's Claude Marketplace listing presents them.

| | Triage Assist | Remediation Assist |
|---|---|---|
| Role | Prioritization agent | Fix agent |
| Starts from | Every finding | A prioritized vulnerability |
| What it does | Ranks findings by real-world risk in the customer's environment | Turns the vulnerability into a fix |
| Result | A prioritized list of attackable vulnerabilities | A fix ready for review |
| Stated benefit | The team works through issues in priority order | Developers spend less time writing patches from scratch |

Triage Assist answers the question of what to work on first. Its ranking is tied to the customer's own environment, and it covers all findings rather than a selection of them.

Remediation Assist answers the question of how to repair an issue once it has been prioritized. Its output is a fix presented for review, so a developer has a proposed change to assess instead of a blank starting point.

The two roles fit in sequence, since the prioritized vulnerabilities that triage produces are the kind of input that remediation works on.

Teams interested in these Claude-powered agents can get Checkmarx through the Claude Marketplace, where a customer with an existing Anthropic commitment can put it toward the purchase.